**Q: We generate Claude tool definitions automatically from internal method paths such as `billing/invoices/create`. What constraints should the generator enforce?**

Start with the name. A client tool's `name` in the Claude API must match `^[a-zA-Z0-9_-]{1,128}$`, which allows 1 to 128 letters, digits, underscores or hyphens. Slashes are outside that set, so your example would become something like `billing_invoices_create`, and long paths have to fit within 128 characters.

Each definition also includes a `description` and an `input_schema`. The description is plain text covering what the tool does, when it should be used and how it behaves. The schema is a JSON Schema object defining the expected parameters. Finally, the generator's output goes in `tools`, a top-level parameter of the API request.